A working reproduction and a proposed patch are two items Anthropic recommends including in a vulnerability report, in its article "Preparing your security program for AI-accelerated offense." The reproduction is a proof-of-concept the maintainer can run or a test case that fails, and Anthropic says it "is more credible than any amount of explanation." The patch should be one the reporter would accept if they were the maintainer. It demonstrates that the reporter understands the codebase well enough to fix the problem in a way that fits the project's conventions.